A 1-hour `cache_control` breakpoint can share a Claude API request with 5-minute breakpoints, provided that it comes first. Prompt caching requires entries with a longer TTL (time to live) to appear before entries with a shorter TTL, so a 1-hour cache entry must precede any 5-minute entries. A sequence of several 1-hour breakpoints followed by one final 5-minute breakpoint meets the requirement. A 5-minute breakpoint placed ahead of a 1-hour breakpoint does not.